**Q: Porting my approval callback from Python to TypeScript, and `ctx.tab_url` doesn't exist. What are the field names?**

The TypeScript spelling is `tabURL`. In the browser toolset class (beta, Claude Python and TypeScript SDKs), the `confirm` callable, which approves or refuses each call, receives a `BetaConfirmContext` carrying the member name, the call's input and the tab's URL.

```python
from anthropic.tools.browser import BetaConfirmContext
# context.member, context.input.to_dict(), context.tab_url
```

```typescript
import type { BetaConfirmContext } from "@anthropic-ai/sdk/helpers/beta/toolsets";
// ctx.member, ctx.input, ctx.tabURL
```

Python code calls `.to_dict()` on `context.input` before serializing it as JSON, while TypeScript code passes `ctx.input` directly to `JSON.stringify`. The tab URL can be absent in either language: it is `None` in Python and `undefined` in TypeScript, so handle that case before parsing it.